A callback may reach your authorization server that you can't tie to anything: no request from Claude is saved under its value, and no flow begun in your product accounts for it. For connectors that let people sign up with Claude, in beta on Claude Platform, the response is to keep the browser away from Claude's `redirect_uri` and redirect it to an error page that you host. That situation is an unmatched `state`. The same handling applies to a callback whose `iss` parameter is wrong or was never included.